**Q: The charts I build in openpyxl sometimes open in Excel with no axes, or with the legend sitting on top of the data. What does Anthropic's xlsx skill set to prevent that?**

Anthropic's xlsx skill tells Claude to set these properties on every new openpyxl chart:

```python
chart.roundedCorners = False
chart.legend.overlay = False
chart.title.overlay = False
chart.x_axis.title.overlay = False
chart.x_axis.delete = False
chart.y_axis.delete = False
```

The `.overlay = False` setting goes on the legend and on each title that you actually gave the chart, axis titles included. The two `delete` lines apply only to charts with axes, so pie and doughnut charts skip them. If these settings are omitted, Excel may draw the title or legend over the plot, round the frame, or draw no axes.